**Is Claude Fable 5.1 still the newest Fable? I'm starting a project and an older tutorial points me to it.**

That tutorial is behind. Claude Fable 5.1 came out on September 1, 2026, and it is now classed as a legacy model. The current model in the Fable line is Claude Fable 5.2. Legacy doesn't mean switched off: you can still call Claude Fable 5.1 on the Claude API with the model ID `claude-fable-5-1`, so the model your tutorial names remains reachable. Anthropic's suggestion, though, is that Fable 5.1 users consider migrating to Fable 5.2, and it provides a migration guide covering what changes between the two. For a fresh project, look at Claude Fable 5.2 first.